**Claude Tag knew something in one public Slack channel that we only told it in a different one. Is that a bug? I assumed every channel had its own memory.**

That behavior is by design. Claude Tag, Claude working in your Slack workspace, records memories as it works, and where a memory lands depends on the channel it was made in. Public channels can add to the shared workspace memory. A note that Claude Tag saves there from one public channel is available when someone asks in another.

A team that doesn't want this sharing should do the work in a private channel, which writes only to its own memory store. Switching an existing channel from public to private doesn't move what's already saved.